A game developer asks Claude Code to untangle a pathfinding bug. Claude finishes thinking, produces no text and no tool call, and the turn closes with:

```text
Part of the response never arrived and no response was produced. Try again.
```

He wonders why Claude Code didn't retry. It did. A response streams as a series of events, and when one is dropped, duplicated or damaged after Claude has completed only its thinking, Claude Code re-issues the request. Only when the re-issued streams break the same way does the turn end, with either that message or `The response stream was malformed and no response was produced. Try again.`

These differ from the notice `The response above may be incomplete.`, which isn't shown when the bad event arrives before Claude has started any text or tool call. His next step is to send the request again.